**`/rename` and the names shown under Remote Control**

`/rename` followed by an unused name, run at a Claude Code session's own keyboard, gives that session a name that appears in `/list-agents` output, the listing of sessions Claude can reach.

```text
/rename api-worker
```

This matters while a session is connected to Remote Control. In that state, `/list-agents` leaves out the first line with the session's own name unless you typed that name at this terminal, with `--name` or with `/rename` and the name, since you launched or last resumed the session.